**Does the `tools` entry change when I go from plain math to uploading files or getting files back from Claude?**

It stays identical. A calculation, an analysis of an uploaded file and a request that generates a file all enable the code execution tool with the same entry in the Python SDK:

```python
import anthropic

client = anthropic.Anthropic()

response = client.messages.create(
    model="claude-opus-5-6",
    max_tokens=4096,
    messages=[{"role": "user", "content": "Compute the variance of [4, 8, 15, 16, 23, 42]"}],
    tools=[{"type": "code_execution_20250825", "name": "code_execution"}],
)
```

The two fields do different jobs. `type` carries the dated tool version, here `code_execution_20250825`, which covers Bash commands and file operations. `name` is simply `code_execution`, with no date. What differs between those request patterns is the message content and how you handle the response, so one shared constant for the tool entry works.